# Worked example: three tasks on one Claude Code screen

Priya has a regular `claude` session open on a bug fix and two more jobs to start. She uses agent view, the Claude Code screen for background sessions, which is in research preview and may change its interface and shortcuts.

Her first move is to background the session she already has. Since it contains messages, `/bg` would work; only a fresh session with no messages makes `/bg` ask for a message first. She picks the other route and presses `←` on the empty prompt, which backgrounds the bug fix and opens agent view in a single step. The bug fix keeps running as a row.

Next she types into the task input at the bottom, beside the keyboard hints:

```text
Investigate why the login test is flaky
```

Pressing `Enter` starts a new background session, and a second row appears. She repeats this for a pull request review. Both new sessions use the model displayed in the agent view header, and the permission mode they begin in is determined by how agent view was opened.

Later, the line at the top counts one session awaiting input, one working and one completed, and the rows sit under Needs input, Working and Completed. Each row lists a name, the latest status or question, and a time, so Priya can see that the flaky-test session has a question.

She wants the whole conversation before answering, so she selects that row and presses `→`; `Enter` would attach as well. The session fills the terminal as a full interactive Claude Code session. After replying, she presses `←` on the empty prompt to detach and is back at the table.